Cost allocation at a museum ticketing and exhibits firm came out a hundred times too high last month, after a script charged Claude Code spend back to each project team. It had read the cost field as dollars.

In the Claude Code Analytics API, cost is reported per model inside each record's `model_breakdown` array, under `estimated_cost`. The `amount` is in cents, and `currency` is always `USD`:

```json
"estimated_cost": {
  "currency": "USD",
  "amount": 113
}
```

This entry means $1.13. The fix is to divide `amount` by 100, then add the figures across every model entry in the record. An actor can have several records for one day, so those need adding too. The numbers are estimates, as the field name says, and the report should label them that way. Calling `/v1/organizations/usage_report/claude_code` requires Admin API credentials.